Copying a token provider from a pod to a VM means changing the socket address. The provider, a function that fetches the JWT-SVID identity token from the Idira Secure Workload Access (SWA) Agent for the Anthropic SDK, uses `unix:///tmp/swa-agent/public/api.sock` in Kubernetes. On VMs and bare metal, use `unix:///run/swa-agent/api.sock` instead, and put it in `SPIFFE_ENDPOINT_SOCKET`. Restrict who can connect there, since a process that gets the token can call the Claude API with the workload's identity.